**What decides the API version my Ruby requests use?**

*Newbie question, sorry! I never chose an API version anywhere in my code. Does the `anthropic` gem just always use the latest Claude API version?*

It doesn't track the latest one. Every request to the Claude API uses an API version, and with the Anthropic Ruby SDK that is the version that was current when your SDK's major version was released. The API version therefore follows the gem's major version, and you move to a new API version by upgrading to a new major version of the SDK.

As a concrete case, Ruby SDK version 2.0.0 is the first to use API version `2026-10-21`. Anthropic's guide "Migrating to API version 2026-10-21" explains how to upgrade.